Suppose a user asks Claude, running as `claude-sonnet-5-5`, to merge two PDF files, and several Agent Skills (packaged instructions and resources) are installed. Claude needs some basis for choosing which Skill to trigger, so it compares the wording of the request with a short statement that each Skill supplies about itself. That statement has to answer "what does this do?" and also "when should it be used?" It lives in the Skill's YAML frontmatter, in the field named `description`.